An HR-software team drafts job postings with an agent. The plan has two parts borrowed from Anthropic's hosted guides: an automatic check of each draft against a list of criteria, and ready-made abilities that the team wouldn't have to author.

Neither is available on a self-hosted Claude Managed Agents server. Outcomes, where a grader checks the work against a rubric, aren't offered, and a `user.define_outcome` event gets a `400` error. The task goes in a `user.message` event instead:

```json
{
  "type": "user.message",
  "content": [
    {"type": "text", "text": "Draft a posting for a payroll analyst. Include duties, location, and how to apply."}
  ]
}
```

The prebuilt skills in the hosted Skills guide's examples are missing as well. The team uploads custom skills in their place, keeping each skill's files in one top-level folder, as in `my-skill/SKILL.md`.